**Trace data from an address you don't recognize**

When trace deliveries reach a receiving server from an address outside `160.79.104.0/21` and `153.61.208.0/20`, one explanation is the platform in use. On Claude Platform on AWS, Anthropic's OpenTelemetry trace deliveries are sent from addresses apart from those fixed outbound ranges. Certain other calls on that platform, as well as on some other clouds and regions, also arrive from unlisted addresses. None of these addresses is fixed, so they may be different later.